**Finding the most demanding work a team gave Claude**

*Where do I see the really hard stuff my team has handed to Claude? Claude Enterprise, smart reports already turned on.*

Look at the section of the smart report titled "Complex, autonomous work." A smart report is Claude's write-up of a sample of your team's session transcripts, and this part surfaces the sessions that scored highest on four measures: how complex the task was, how much time it saved, how long Claude worked on its own, and how much expertise the work required. It gives you examples of ambitious use across the team for planning adoption. Smart reports should not be used to evaluate individual performance or to make employment decisions.